A man with epilepsy types out how his week went, returns a few days later, and hopes the assistant still knows what he wrote, because he has trouble recalling it himself. The Epilepsy Foundation saw this kind of use in its weekly analysis of Sage, its Claude-powered epilepsy assistant. David-Alexandre Jost, the Foundation's Chief Technology and Innovations Officer, said what stood out was how many power users treat Sage as a diary and want it to remember. He explained that a lot of people in the community live with cognitive challenges, so a conversation from a few days ago can be hard to recall, and it matters to them if Sage can hold onto those details. At the time of his interview with Anthropic, Sage could not do so, because every session started fresh.